**Q: My understanding is that `AnthropicFoundry` subclasses `Anthropic` in the Python SDK but doesn't use the first-party credential chain. Is that correct?**

Yes. In anthropics/anthropic-sdk-python, `AnthropicAWS`, `AnthropicFoundry` and `AnthropicGoogleCloud` are all subclasses of `Anthropic`, and all three are kept off the first-party credential chain. The piece responsible is `_is_base_client()`. The repository's CLAUDE.md contributor guide gives the reason: these platform clients have their own auth. So although they are subclasses of `Anthropic`, `_is_base_client()` holds them apart from that credential chain and leaves authentication to each client's own mechanism.